Error messages for a payment flow are one example of interface text that Claude can draft with tone guidance, alternative wordings and localization notes attached:

```
/ux-copy error messages for payment flow
```

Microcopy, empty states and onboarding flows can be requested too, and existing copy can be submitted for review rather than written fresh. Brand voice guidelines enter the picture when a knowledge base is connected. The command at work is `/ux-copy`, from the Design plugin in Anthropic's `knowledge-work-plugins` repository.